# Worked example: revising and retiring a Managed Agent in PHP

Suppose a team has a coding agent on Claude Managed Agents, held in `$agent` after a call to `$client->beta->agents->create()` in the PHP SDK. They now want the agent to write tests as part of its work, which means changing its system prompt.

An agent object cannot be altered within a version. When an update changes the agent, the platform creates a new version. The update call takes the agent ID as its first argument, then the version, then the fields to change:

```php
$updatedAgent = $client->beta->agents->update(
    $agent->id,
    version: $agent->version,
    system: 'You are a helpful coding agent. Always write tests.',
);
echo "New version: {$updatedAgent->version}\n";
```

The new version number is on the returned object, `$updatedAgent->version`.

To review the history, the team lists every version. The list lives under `agents->versions`, and `pagingEachItem()` hands the items to a `foreach` loop one by one. Each item carries a `version` and an `updatedAt` date:

```php
foreach ($client->beta->agents->versions->list($agent->id)->pagingEachItem() as $version) {
    echo "Version {$version->version}: {$version->updatedAt->format(DateTimeInterface::ATOM)}\n";
}
```

Later the team decides to archive the agent. That call needs only the ID, and its result records the time of archiving in `archivedAt`, which formats the same way as `updatedAt`:

```php
$archived = $client->beta->agents->archive($agent->id);
echo "Archived at: {$archived->archivedAt->format(DateTimeInterface::ATOM)}\n";
```